Less self-checking is the price of the lowest token-spending setting on Claude Sonnet 5.6, while the highest setting risks using far more tokens without improving anything. Between those ends, `low` and `max`, sit three more levels. The recommended start is `medium`, the default, written explicitly in the request; in Python that is `output_config={"effort": "medium"}`. From there, test on your own tasks and step through `high` and `xhigh` before the top level. These five values belong to Claude Platform's effort parameter.